Point-of-sale software for food trucks is adding Claude-written menu blurbs. The Java app already sends its traffic through an HTTP library that the team knows well, and nobody wants a second one bundled just for this feature.

The Anthropic Java SDK is divided into three artifacts so that the default HTTP client can be replaced without unnecessary dependencies coming along. The one this team needs is `anthropic-java-core`. It has no OkHttp dependency, and it exposes `AnthropicClient`, `AnthropicClientAsync` and their implementation classes. All of these can work with any HTTP client.

In practice, the team depends on `anthropic-java-core` in place of `anthropic-java`, writes a class that implements the SDK's `HttpClient` interface on top of its library, and constructs `AnthropicClientImpl` or `AnthropicClientAsyncImpl` with that class.